# How to review tiered math worksheets for common failures

The math reference of Anthropic's `k12-lesson-differentiation` skill sets rules for the Below, At and Above worksheets that Claude writes. These steps turn several of those rules into a review pass.

**Step 1. Scan the Below worksheet for scaffolds that fail.** Flag any algorithm taught ahead of conceptual understanding. Flag templates that are filled in except for the answer. Flag multiple-choice items where the original task required open production. All three are named failure modes, alongside keyword strategies.

**Step 2. Test every second scaffold.** Identify the primary scaffold on a problem, which Claude is told to pick first. Keep an additional one only when it adds a genuinely different mode. Remove it if it repeats the cognitive work of the primary.

**Step 3. Look for announced removals.** A scaffold that is on Problem 1 and gone by Problem 3 should vanish silently. Delete labels, asides or comments such as "Try it without the diagram" or "(No organizer this time)". Students should meet the problem on its own terms.

**Step 4. Question the Above extension.** Ask: "what new thinking does this require that the at-level student isn't already doing?" The answer should fit one of four types:

- a new cognitive operation, where the student analyzes, evaluates or creates (a Bloom/DOK shift);
- structural insight into a generalization, equivalence or inverse relationship;
- a forward-standard preview with a real conceptual element from a higher grade, not just notation or vocabulary;
- an open generative task, such as writing a problem, designing a counterexample or building an argument.

Reject the extension if it only swaps notation, offers more of the same, or restates the at-level task.